**Which feature fits a task with hundreds of pieces?**

Picture several hundred contracts to read and one combined set of findings to deliver. Working through them one after another is slow for a lone agent, whereas agents running concurrently can finish earlier. In Claude Managed Agents, currently in beta, the agent can write a program that organizes many agents into phases and merges their results. That program is a workflow, and the feature is called dynamic workflows. Cross-checking a large number of sources is another task of the same shape. On Amazon Bedrock the required `multiagent_20261001` type isn't available.